When the exact time of a local session's latest retained call matters, a Claude Compliance API client should retrieve the session or its messages instead of relying on the list. In results from `GET /v1/compliance/apps/sessions/local`, a session that is still active at a page boundary, or at the upper end of a `created_at` window, may briefly show a time behind its real last activity. The listed `updated_at` is therefore a lower bound. Retrieval does not give an exact value for sessions marked `truncated` (over 100,000 inference calls), whose `updated_at` is a lower bound there too.